`activate` and `delete` are two methods on `client.beta().organization().external_storage()`, a beta resource in the Anthropic Rust SDK, and each acts on one external storage entry. `activate(ExternalStorageActivateParams)` calls `POST /v1/organizations/external_storage/{external_storage_id}/activate` and returns `BetaExternalStorage`. `delete(ExternalStorageDeleteParams)` calls `DELETE /v1/organizations/external_storage/{external_storage_id}` and returns a different type, `BetaDeletedExternalStorage`.

```rust
// params is an ExternalStorageActivateParams; returns BetaExternalStorage
client.beta().organization().external_storage().activate(params).await
```